Up to 66% less time spent on clinical data abstraction, along with cost savings stated as "+50%," are the headline results in Anthropic's case study of a healthcare company that uses Claude to pull registry answers from medical records. The time reduction is reported as coming with better data quality. A further reported gain is that clinically complex questions, which could not be automated before, can now be processed. The company is Carta Healthcare, whose pipeline extracted evidence with Claude Haiku 3.5 and Claude Sonnet 4.